**Q: On a request mismatch error, should I keep the fallback credit token or throw it away?**

That depends on which of two causes applies. The error in the fallback credit beta on Claude Platform (`fallback-credit-2026-07-01`) reads:

```text
fallback_credit_token: request body (including render-shaping fields such as tool_choice/thinking) does not match the original refused request
```

If your retry appended the refusal's partial response as an assistant message, that content may not match or may not be accepted. Keep the token and resend without the assistant message.

If a field, a message or a beta differs from the refused request, you have a choice. Restore the original value and keep the token, or keep your change and retry without the token.